CLAUDE.md, the contributor guide of the Anthropic C# SDK, collects several I/O rules under "Disposing things the caller still needs, and other I/O slips." A `CancellationTokenSource`, stream or `HttpResponseMessage` must not be disposed, or put in a `using`, while the returned object still depends on it. Reads may return fewer bytes than requested; they stay async and take the caller's `CancellationToken`. Library `await`s use `.ConfigureAwait(false)`. Console output is limited to the existing user-facing warnings on `Console.Error`.